**Split, narrow custom tool, or `always_ask`: three designs**

The split, the narrow custom tool and `always_ask` are the three recommended designs for a Claude Managed Agents (beta) agent that must read untrusted input (text outsiders can write) and also act. The split uses one multiagent session in which a lead agent gives tasks to a fetcher, which reads the web, and a writer, which changes files or records. With a narrow custom tool, your application runs the tool, checks its input and holds the credential. `always_ask` on the powerful tool has a person approve each call.